**Claude Security projects: multiple repositories**

A project in Claude Security, Anthropic's vulnerability scanning product, can hold multiple repositories. Because of that, Claude can catch issues that live between services. Anthropic's example, from its October 21, 2026 announcement, is a backend that trusts input a client was supposed to validate.